Tomasz maintains an in-house HTTP wrapper for a publishing company. He is adding a call that changes bucket settings for the company's Google Cloud project and needs to know which headers the wrapper should attach.

The call is the Claude API beta endpoint Update Google-Managed Project Data Controls. It takes an `anthropic-beta` header, an array of beta names, and an optional `anthropic-version` header. This example request carries both, plus the credential:

```bash
curl https://api.anthropic.com/v1/organizations/providers/google/projects/$PROJECT_NUMBER/data_controls \
    -H 'Content-Type: application/json' \
    -H 'anthropic-version: 2026-10-21' \
    -H 'anthropic-beta: google-managed-data-controls-2026-09-01' \
    -H "Authorization: Bearer $ANTHROPIC_API_KEY" \
    -d '{"storage": {"type": "disabled"}}'
```

The beta name is `google-managed-data-controls-2026-09-01` and the version value is `2026-10-21`. The bearer credential must identify a user or a service account, because an Admin API key gets a `403` error. Tomasz substitutes his own body, since the one shown turns customer-owned storage off and removes every region's bucket.